Every outbound request from a laundry-pickup service used to show up in its performance monitoring. Since the team upgraded the `anthropic` Python SDK to 1.x, calls to Claude are missing from the traces, although customers still get replies and no error has been logged.

The cause is the SDK's HTTP layer, which moved in 1.x from `httpx` to the maintained fork `httpx2`. Tracing and APM (application performance monitoring) instrumentation that patches `httpx` stops seeing SDK traffic, and it does so silently.

Three strings reveal such a setup. The first two belong to OpenTelemetry, and the third is Sentry's:

```bash
rg -n -F -e "HTTPXClientInstrumentor" \
         -e "opentelemetry.instrumentation.httpx" \
         -e "HttpxIntegration"
```

Running this search as part of the 0.x to 1.x inventory puts the instrumentation code on the review list, since no exception will point to it later.